**Egress policy in three parts**

The egress policy is the set of outbound rules that the container's network enforces around a browser driven through Claude's browser toolset (beta, Python and TypeScript SDKs).

1. **Ranges:** deny link-local and private addresses for both IPv4 and IPv6, the cloud metadata address `169.254.169.254` among them.
2. **Hosts:** permit connections solely to those the task requires. Rules that match on IP addresses need the allowed hostnames resolved when the container starts.
3. **DNS:** permit it to the container's resolver alone.